The Sonos plugin for Claude manages which rooms play together. Its Claude marketplace listing says it can group and ungroup rooms for synchronized multi-room listening, and that it can move the music from one room to another. Three of its listed tools have names that match these actions: `add_players_to_group` and `remove_players_from_group` for grouping and ungrouping, and `move_audio_to_players` for moving the music.